**Q: My script runs well past 15 seconds when read aloud. How does the QuickDesign skill break it up for Seedance 2.0?**

Seedance 2.0 segments top out at 15 seconds, so the QuickDesign skill (quickdesign plugin, anthropics/claude-plugins-community) has Claude split longer speech into several segments, starting from two formulas:

```
total_seconds = ceil(total_words / 2)
segment_count = ceil(total_seconds / 15)
```

The first estimates speech length at about 2 words per second, and the second gives the number of segments. Words are then distributed at sentence or beat boundaries, never mid-sentence. Each segment gets its own tight duration, computed from its own word count as `ceil(words / 2)` seconds, instead of a uniform 15 seconds.